**Where to follow and report on MCP in Claude.ai**

Someone working with the Model Context Protocol (MCP) in Claude.ai may want news of technical changes, a place to file a bug report, or a way to ask for a feature. One GitHub repository is the communication hub for all three needs. Its README heading reads "Claude.ai MCP Integration", and its name on GitHub is anthropics/claude-ai-mcp.